**`ttlMs: null` versus a very long finite TTL**

`ttlMs: null` is the explicit no-expiry request on `events/subscribe` in the MCP Events Extension proposal (SEP-3415, 2026-10-05). The proposal advises using it, in preference to a very long finite TTL, when a webhook subscription has to outlive about a day.

```jsonc
"ttlMs": null
```

At the other end of the range, a server that expects only short-lived subscribers can reasonably cap its grants at minutes to an hour. A coding agent following a single CI run is an example of such a subscriber.